**Our tests assert exactly which error type each bad request triggers, and they list every allowed streaming event type. Safe, since the version header never changes?**

Those two assertions cover areas that Anthropic may change without issuing a new Claude API version. Holding the `anthropic-version` request header constant preserves existing input parameters and existing output parameters. It doesn't lock everything else.

Within one version, Anthropic may change the conditions under which specific error types occur, so a request that triggers one error type today isn't guaranteed to trigger it under identical conditions later. Anthropic may also add new variants to enum-like output values, meaning output fields that take one value from a known set. Streaming event types are an example. Loosen both tests, and let your client tolerate an event type it doesn't recognize.